**Do I keep using the same admin command-line tool after upgrading self-hosted Claude Managed Agents from 0.18.0 to 0.20.0, or is there a new one to install?**

Switch to the one that ships with the new release. The `find-message` command in the old admin CLI fails on 0.20.0, even though it works on 0.18.0.

The tool to use is `cma-server-admin` from the new release's archive, the `.tar.gz` file that you extract when you prepare the upgrade. Look through your runbooks and scripts for calls to the old CLI's `find-message`, and point them at the `cma-server-admin` that came in the 0.20.0 archive.